Jonas is new to building agents and has three ideas on his whiteboard: something that looks up topics on the web by itself, something that splits work among helpers, and something that watches his team's GitHub builds.

The Claude Cookbook has three Claude Agent SDK recipes from September 2025 that match. "The one-liner research agent" builds an agent for autonomous research using the Claude Code SDK with WebSearch. "The chief of staff agent" builds multi-agent systems with subagents, hooks, output styles, and plan mode. "The observability agent" connects agents to external systems through MCP servers for GitHub monitoring and CI (continuous integration) workflows. All three are at platform.claude.com/cookbook under Claude Agent SDK and Agent Patterns, so Jonas can pair each whiteboard idea with one recipe, in that order.